A solo advisor forgot to link her contact-management tool before asking for an estate brief. Midway through, she asks why the assistant doesn't just try that tool again.

Anthropic's estate-and-tax-brief skill, in Claude for Financial Advisors, treats a `NOT CONNECTED` return as its Connector Placeholder Convention case, the rule for systems not connected in the session. Claude itself, not the `claude-for-financial-advisors:source-extract` subagent that attempted the read, makes the offer of a manual fallback. The read is never retried by re-dispatching the same extractor. The four data reads fire in one message, and a system that wasn't reachable then doesn't become reachable by firing the same read again; a second dispatch would return `NOT CONNECTED` again at the same cost. If she connects the tool later in the conversation, pulling from it is a fresh request rather than a retry.